**Q: What has to happen before a Claude Enterprise plugin version that's waiting on its content scan goes live? Does someone approve it?**

Normally nobody has to. While content scanning is on, the gate is the version's scan result: its `content_scan` must read `completed` with an assessment of `pass` or `warn`. A passing result looks like this:

```json
{ "status": "completed", "assessment": "pass", "reason": null }
```

After that, the version is normally served without anyone choosing it.

Some waiting versions never get there. The scan can fail, or an upload can cancel the wait. For that reason, don't write Plugins API code that polls until `served_version_id` (the version members get) equals `latest_version_id` (the newest version), because the two may never match.